**`--server-url` in the MCP Inspector**

`--server-url` points the MCP Inspector, the testing and debugging tool for Model Context Protocol (MCP) servers, at a remote server. It is the alternative to passing a launch command as the Inspector's arguments. For a remote HTTP server, it is paired with `--transport http`. The example has no mode flag, so it starts the default Web client.

```bash
npx @modelcontextprotocol/inspector --server-url https://api.example.com/mcp --transport http
```